Omar keeps an inventory of who set up each automated login for his organization, and when. He fills it in by hand after every change and often forgets details.

The Claude API's beta endpoint `POST /v1/organizations/federation_rules` already returns what he needs. A successful call gives HTTP 200 and an object with `"type": "federation_rule"`, the rule that binds an external OIDC identity to Anthropic. It is identified by `id`, `name` and `description`. Its behavior appears in `issuer_id`, `issuer_name`, `match`, `target`, `oauth_scope` and `token_lifetime_seconds`. Workspace enablement appears in `applies_to_all_workspaces`, `workspace_ids` and the legacy `workspace_id`. History appears in `created_at`, `updated_at` and `archived_at`, alongside `created_by_actor_id`, `updated_by_actor_id` and `archived_by_actor_id`.

Omar can store this response directly. The `attributes` field is not yet supported and is always null, and `workspace_ids` is ignored at exchange time when `applies_to_all_workspaces` is true.